`memstore_...` identifies a memory store in Claude Managed Agents (public beta). The store's scope is the workspace, not an individual session, and the small text documents inside it persist across sessions. A session gains access when the store is listed in its `resources[]`, which is possible only at session creation. In Python, with `store`, `agent` and `environment` already created:

```python
session = client.beta.sessions.create(
    agent=agent.id,
    environment_id=environment.id,
    resources=[
        {"type": "memory_store", "memory_store_id": store.id}
    ],
)
```